A platform engineer at a game studio manages the company's Claude Console organization. He wants a dashboard panel of spending caps with the latest additions at the top, and he is unsure whether he needs permission before building it.

The List Spend Limits endpoint of the Claude API, `GET /v1/organizations/spend_limits`, supplies the data. For a Claude Console organization it returns limits newest first, which matches the order his panel needs. The list includes any `usage_tier` limit, which is read-only, so the panel should not offer an edit button for that row.

He does need access first. Listing a Claude Console organization's limits is in an early access preview, and the way to request it is to contact the studio's Anthropic account team. The endpoint is also in beta, so requests must carry `spend-limit-reads-2026-09-26` in the `anthropic-beta` header.